A translator who prefers a Chromium-based browser other than Chrome, and who often works from her phone, wants to know where Claude's browser extension will actually run and whether it can open the documents saved on her laptop. As of August 12, 2026, Claude in Chrome did not yet run on other Chromium browsers or on mobile, so she needed Chrome itself on a computer to use the extension. Working with files on her computer, or with other applications, still required the Claude desktop app. Because the side panel runs a Claude Cowork session, she could begin in Chrome and then continue that session in the desktop app to bring in her local documents.